**Two predictors in use, one or two held in reserve**

The minimum for screening candidate binders is two structure-prediction programs, and the ideal setup keeps one or two others aside for a final check. The pool to draw from is Protenix, ESMFold2, Chai-1, Boltz-2 and AlphaFold2-multimer run through ColabFold. During design, the Claude Code session works with two of them. This arrangement is described in the guide for Binder Gauntlet, Anthropic's `binder-gauntlet` skill for designing and checking de novo miniprotein binders.